Size cut both ways when a stress-test file was chosen for the run1-toml migration of toml 0.10.2, the first dogfood of Anthropic's code-migration kit. A file could produce a diff too big for the inspector to hold, which eliminated the 1057-line decoder.py. A file could also be so trivial that it would expose a fault in no rule, which eliminated tz.py, ordered.py and __init__.py.